**Worked example: one Claude Tag request, two kinds of connector**

Claude Tag (beta) puts Claude in a Slack channel to work alongside a team. When Anthropic announced personal connectors for it on September 24, 2026, it illustrated the feature with a user named Priya in #checkout-migration, a channel connected to GitHub. A personal connector is a tool linked to one user's own Claude account, as opposed to a shared connector that an admin attaches to the channel.

Priya's request reads: "@Claude check my Google Drive doc 'Checkout migration, Q3' against what we've shipped. What's still open?"

1. Claude reads the merged pull requests through the channel's GitHub connector.
2. The planning doc is one that only Priya can open. Before personal connectors, Claude would have stopped at this point.
3. Claude now reads the doc through Priya's Google Drive connector, separately from the channel's work.
4. Claude posts what shipped and what is left.

How the last step happens is up to Priya, because the person whose connector is used decides how the information is surfaced. Her plan isn't sensitive, so she uses auto mode, in which the response posts automatically unless Claude determines there is sensitive content that needs her review. Claude screens the comparison before it posts. For a document she would rather check first, she can switch to review mode and see the response before the channel does.

Admins are due to get a say as well: Anthropic said in the same announcement that on Enterprise plans they will be able to require review for everyone.